Token counting in the Claude API, done with `client.messages.count_tokens()`, is free. It also has its own rate limit, separate from the rate limit for sending messages. Because the two limits are separate, calls to `count_tokens()` don't use up the limit for sending messages. An app that summarizes uploaded PDFs can count each request first, pay nothing for the count, and keep its message-sending limit for the summaries themselves.